`agent.tool_use` and `agent.mcp_tool_use` are the Claude Managed Agents (beta) events for calls to an agent's built-in tools and MCP tools. If those tools ask for confirmation, your event loop needs a branch that answers every such event whose `evaluated_permission` is `ask`. The branch has to make a real decision: one that allows every call would make `always_ask` behave like `always_allow`.